Jamal administers the MCP server that gives Claude room booking tools at an accounting office. A staff member asked for a room on January 1, when the office is closed, and the call failed. Jamal considers having the failure text suggest the next business day.

Only the staff member knows which other day would work, so the choice is theirs. When the person using Claude has to decide how to resolve an MCP tool failure, the error message should tell Claude to ask that person:

```plaintext
The office is closed on January 1. Ask the staff member to choose another day.
```

The message states the problem and then directs the decision to the person who can make it. Jamal found this wording by asking who can fix the problem. If Claude could have fixed it alone, as with a wrongly formatted hour, the message would explain the correction.